**What is Claude Tag read-only mode actually for?**

*I manage Claude Tag with Terraform and a colleague suggested read-only mode. What does it do?*

It is an organization-level setting that restricts the changes people can make by hand to Claude Tag, both in claude.ai and in Slack. The goal is to help Claude keep behaving the way your pipeline configured it. "Pipeline" here means whatever automation calls the Claude Tag API, either your own scripts or Terraform configuration like yours. With the mode on, most manual edits are refused, which leaves that automation as the main source of settings. The Claude Tag API is in beta and is offered only to Claude Enterprise organizations.